# The Code tab in Claude Desktop's late August 2026 releases

Claude Desktop runs Claude Code sessions in its Code tab and ships with a bundled copy of the Claude Code command-line tool. Two releases at the end of August 2026 touched this part of the app.

**v1.40609.0 (2026-08-27)** added three things for people working in Code sessions.

The first was `/resume`. This command searched the Claude Code sessions that had been started from the terminal on the same computer and let the user continue one inside the app. The conversation carried on in the same transcript.

The second was `/mcp`. Typed in a local session, it opened a view of that session's MCP servers, drawn from four places:

- `.mcp.json`
- `~/.claude.json`
- plugins
- the user's claude.ai connectors

The view showed live status for the servers and offered three actions: Connect, Reconnect and Re-authenticate.

The third applied to cloud sessions. Claude could suggest side tasks, meaning follow-up work, and the user could start a suggestion with one click. There were three destinations to choose from: the user's own machine, the cloud, or the same session.

**v1.40609.1 (2026-08-30)** followed three days later with a single listed change: the bundled Claude Code CLI moved to version 2.1.255. It reported no user-facing changes for Code, Cowork or third-party (3P) deployments.